The Twilio plugin for Claude provides two tools, shown under the "Tools" heading of its Claude marketplace listing:

```
twilio__search
twilio__retrieve
```

Each name begins with `twilio`, followed by two underscores. The listing describes the plugin as a way to build SMS, voice, email and AI agent features with Twilio's docs and API specs, and says that it needs no sign-in and only reads documentation.